The `tools` parameter of the Anthropic SDK tool runner, which runs the agentic loop, accepts a browser toolset driver directly. Pass the driver instance itself as the entry. A driver is the object that operates the browser for the beta browser toolset. In this Python example, `browser` is that instance and `client` is `Anthropic()`:

```python
runner = client.beta.messages.tool_runner(
    model="claude-opus-5-6",
    max_tokens=1024,
    tools=[browser],
    messages=[{"role": "user", "content": "Open example.com and tell me its heading."}],
)
```

The TypeScript form is `tools: [browser]`.